On the train home, a marketing lead realizes that a draft she set in motion at her desk needs a different angle. She has only her phone, and she also wonders whether her teammates can see the half-finished work.

Claude projects work on the web and in the Claude desktop and mobile apps, so she can steer any thread from her phone as well as her computer. A thread is one of the parallel strands of work that Claude creates inside a project.

Two more details apply to the redesigned projects, in beta on Team and Enterprise plans. Each new project opens from both the Chat tab and the Code tab. A new project also isn't shared with other members, which answers her second question: her teammates are not in it.